Before an Owner can grant connectors to a team or attach a cap to one in Claude Enterprise, there must be groups for those controls to scope to. Settling the number of organizations a company runs, and the groups inside each of them, therefore comes ahead of everything else in the rollout. That opening decision, first among the five, is named Structure & Identity.